# Questions and Answers on Hookify Rule Authoring

**How does Claude learn the rule format when `/hookify` runs?**
The command file, `plugins/hookify/commands/hookify.md` in the hookify plugin, opens with an instruction to load the `hookify:writing-rules` skill through the Skill tool. That skill covers rule file format and syntax, and loading it comes first.

**Which tools does the command allow?**
Seven are listed in its frontmatter: Read, Write, AskUserQuestion, Task, Grep, TodoWrite and Skill.

**What is a rule file called?**
Every rule has its own file, `.claude/hookify.{rule-name}.local.md`.

**What makes a good rule name?**
The convention asks for kebab-case (lowercase words joined by hyphens), a descriptive name, and an action verb at the start. The verbs given are block, warn, prevent and require. Three names that follow the convention are `block-dangerous-rm`, `warn-console-log` and `require-tests-before-stop`.

**Can a rule check more than one thing?**
Yes. A rule with multiple conditions puts a `conditions` list in its frontmatter where a simple rule has one `pattern`. Each condition states a `field` to inspect, an `operator` to apply and a `pattern` to match. The command supplies this template:

```markdown
---
name: {rule-name}
enabled: true
event: file
conditions:
  - field: file_path
    operator: regex_match
    pattern: \.env$
  - field: new_text
    operator: contains
    pattern: API_KEY
---

{Warning message}
```

The first condition applies `regex_match` to `file_path` with the pattern `\.env$`. The second applies `contains` to `new_text` with the pattern `API_KEY`.